Of the two APIs that Anthropic SDK OpenTelemetry tracing supports, the Messages API alone is listed as Available on all seven platforms: the Claude API, Claude Platform on AWS, Amazon Bedrock, Amazon Bedrock (bedrock-runtime), Claude Models on Google Cloud (Anthropic managed), Claude Models on Google Cloud (Google managed), and Microsoft Foundry. All models are included on each. The other API, Managed Agents, is listed on only the Claude API, Claude Platform on AWS, and the Anthropic-managed Google Cloud offering.